**I assumed I'd need Zod or some other library to describe the data my agent should return. Is that required?**

It isn't. Structured outputs in the Claude Agent SDK accept a JSON Schema written by hand as a plain object. This TypeScript example describes a company, with two string properties, one number property, and only `company_name` marked as required:

```typescript
const schema = {
  type: "object",
  properties: {
    company_name: { type: "string" },
    founded_year: { type: "number" },
    headquarters: { type: "string" }
  },
  required: ["company_name"]
};
```

Pass it to `query()` in the options as `outputFormat: { type: "json_schema", schema: schema }`. In Python, the same schema is a dictionary passed through `output_format`. Zod (TypeScript) and Pydantic (Python) are alternatives for when you want full type safety and strongly typed objects.